**Q: Set `LOG_LEVEL: debug` under `env` in my plugin eval case. Run fails. Why?**

The key name is the problem. In a Claude Code plugin eval case run by `claude plugin eval` (v2.1.269 or later), the `env` field adds environment variables to the child session, the `claude -p` process in which the agent under test runs. Every key has to match the pattern `EVAL_[A-Z0-9_]*`, meaning the prefix `EVAL_` followed by uppercase letters, digits, or underscores. A key outside that pattern isn't skipped; it fails the run.

Rename the variable and have your plugin read the new name. The field defaults to `{}`, so leave it out when a case needs no extra variables.

```markdown
---
env:
  EVAL_LOG_LEVEL: debug
---
Run the release checklist skill.
```